**Q: What wording actually gets Claude Opus 5 to be brief in a chat product? Do I need an elaborate style guide?**

A short conciseness instruction is effective, so nothing elaborate is required. Claude Opus 5's default user-facing responses are longer than prior Opus models', and explicit prompting is the way to control that. This example suits a user-facing multi-turn product:

```text
Keep responses focused, brief, and concise. Keep disclaimers and caveats short, and spend most of the response on the main answer. When asked to explain something, give a high-level summary unless an in-depth explanation is specifically requested.
```

The instruction asks for overall brevity, limits caveats, and makes summaries the default while leaving in-depth explanations available to users who specifically ask.